**Refused saves on the Security posture page**

A refused save is the claude.ai Security posture page declining, on purpose, to save an attestation on a control. For the comment-related messages, the page refuses because saving might delete a comment that is hidden from the person saving. The kind of change makes no difference: selecting another value for the attestation and renewing it with the same value meet the same refusal. The page can also refuse saves for other causes, with other messages.